**A block that closed but did not finish**

Seeing a block close in a raw event stream does not prove that Claude completed it, because a pause can end the stream partway through. A client that assembles responses by hand has to keep such a block out of `content`. The signal is the flag `incomplete: true` on the block's close. It applies to Resumable Messages, a Claude API beta whose requests should each be streamed, just like any other long request.